**Q: We use rate limits, non-standard ports and SMS-based MFA. Those should hold up just as well against AI-driven attackers, right?**

Not according to Anthropic's guide on Zero Trust for AI agents. The guide lists rate limits, non-standard ports, SMS-based MFA (multi-factor authentication) and extra pivot hops as mitigations whose value comes from friction rather than a hard barrier. Such mitigations, it says, degrade significantly against an adversary that can grind through tedious steps at scale. The reason it gives is that agentic attackers have "unlimited patience and near-zero per-attempt cost," so making an attack slower or more laborious offers much less protection against them.